Claude Fable has three current models on the Claude API, each identified by an alias, the recommended model ID. `claude-fable-5-2` refers to Claude Fable 5.2, `claude-fable-5-1` refers to Claude Fable 5.1, and `claude-fable-5` refers to Claude Fable 5. Their status is Active, and their limits match: a context window of 1M tokens and a maximum output of 128K tokens.